When a macOS app built on the Zoom Video SDK cannot join a session, the token and the credentials are the places to look. Is the token valid, or has it expired? Do the Video SDK credentials in the app match those used by the backend? Both questions come from the "Session join fails" entry of the Zoom plugin's macOS troubleshooting guide, published in Anthropic's `knowledge-work-plugins` GitHub repository.